A product manager at a car rental company is listing which parts of the booking page can be hidden from support agents during a shared browsing session. Her list includes a line of text, a typed field, a dropdown, a photo and a hyperlink. Privacy masking in the Zoom Cobrowse SDK, the feature that hides chosen elements from agents through the `piiMask` setting, covers only some of these. The zoom-cobrowse-sdk skill in the partner-built Zoom plugin (anthropics/knowledge-work-plugins) lists text nodes, form inputs and select elements as supported. Images and links are listed as not supported. Her text line, typed field and dropdown can therefore be masked, for example with a selector such as `.pii-mask` in `maskCssSelectors`, while the photo and the hyperlink cannot be hidden by this feature.